When a Reply.io outreach sequence isn't sending, a user can work out the reason through Claude instead of opening the dashboard. The same connection lets that user pull stats for sequences, compare how several sequences perform, and start, pause or archive them. All of these abilities come from Reply.io MCP for Claude, a plugin in the Claude marketplace.